**Q: My understanding is that once you define a custom model list for Claude Code with `modelPicker`, the built-in models always disappear from `/model`. Correct? We mostly want to add a few Bedrock models.**

That's not correct. The `modelPicker` setting, which an organization uses to curate the models its developers see under Claude Code's `/model` command, works in two ways. The curated set can be added to the built-in lineup, or it can replace that lineup. In your case, adding is the option that fits, since it keeps the built-in models and lists yours as well. As for Bedrock, the ordered, labeled set of models that `modelPicker` defines can include Amazon Bedrock model IDs, and it can include Google Cloud model IDs too.